**Sharing a `/vendor-risk` skill with teammates**

A custom skill such as `/vendor-risk`, saved from a vendor review in Claude Cowork, carries a team's risk tiers, deal-breaker controls and memo format. Sharing it gives procurement, security and legal the same way of scoring every vendor. The approval chain then reads a consistent memo regardless of which person ran the review.